**Getting fine-grained tool streaming through a gateway**

Once Claude Code's requests route through a custom base URL, fine-grained tool streaming is disabled by default. It is one of the direct-connection defaults, meaning settings that Claude Code applies by default only when it talks straight to Anthropic's API without an LLM gateway in between. A gateway receives the feature only if developers opt in, and the opt-in is an environment variable set to `1`:

```bash
CLAUDE_CODE_ENABLE_FINE_GRAINED_TOOL_STREAMING=1
```